**What a production URL policy must cover**

A URL policy for the beta browser toolset (Python and TypeScript SDKs) is your code, and making it ready for production is your responsibility. A simple example that allows `http` and `https` on a short host list isn't production grade. Areas that need more work include:

- Clicked links, submitted forms, redirects, and a page's own requests, which only the driver sees.
- Hostnames and URLs from page content, which an attacker can choose.
- Parsing URLs as the browser does, not by a plain string split.
- URL schemes, which the SDK doesn't check.
- Container egress rules, for what no URL check can see.